**Claude needs our staging database URL during a deploy run. Am I right that the Claude Code Base Action lets me pass env vars through `settings`, including ones that come from GitHub secrets?**

You are right. The Claude Code Base Action (`anthropics/claude-code-base-action`) passes custom environment variables to Claude Code through the `env` object inside its `settings` input. The values in that object are available during the Claude Code session, and they can reference GitHub secrets such as `${{ secrets.STAGING_DB_URL }}`.

```yaml
- name: Deploy with custom environment
  uses: anthropics/claude-code-base-action@beta
  with:
    prompt: "Deploy the application to the staging environment"
    settings: |
      {
        "env": {
          "ENVIRONMENT": "staging",
          "DATABASE_URL": "${{ secrets.STAGING_DB_URL }}"
        }
      }
    anthropic_api_key: ${{ secrets.ANTHROPIC_API_KEY }}
```

The example uses inline JSON, and `settings` also accepts a path to a settings JSON file.